# Questions and answers: a Claude Code settings profile stopped applying

These answers use activity types from the Claude Compliance API endpoint `GET /v1/compliance/activities`.

**How does a profile reach a user in the first place?**
Claude Code group-based managed settings rely on an assignment list, which is a ranked mapping of user groups to settings profiles. The list can include a catch-all profile for users in no listed group, but that entry is optional.

**Which activity shows that the mapping was rewritten?**
`org_claude_code_managed_settings_assignments_updated` is recorded when the assignment list is replaced, covering both the ranked mapping and the optional catch-all.

**What if the group was deleted?**
Deleting a group that has an assigned profile produces `org_claude_code_managed_settings_assignment_deactivated`. The profile no longer applies through that group.

**Which directory activities are worth placing on the same timeline?**
The directory sync connection has three: `org_directory_sync_add_initiated` when setup is initiated, `org_directory_sync_activated` on activation, and `org_directory_sync_deleted` on deletion. Resyncs have three more: `org_directory_resync_started`, `org_directory_resync_completed` and `org_directory_resync_failed`.

**Does `org_directory_resync_started` mean that the resync worked?**
No. The resync is started asynchronously. Success is recorded as `org_directory_resync_completed`, and failure as `org_directory_resync_failed`.

**Is a Microsoft Entra tenant change listed among the directory sync types?**
It has its own pair. Linking an Entra tenant to the organization is `org_entra_tenant_linked`, and unlinking it is `org_entra_tenant_unlinked`.